Syncing deskphones, creating or changing firmware update rules, updating a device's provision template, bringing a Zoom Room into Zoom Phone, giving common areas phone numbers and calling plans, and adding an emergency service location are all device and site administration tasks. The reference of classic Zoom OAuth scopes in the Zoom plugin for Claude, found at `partner-built/zoom-plugin` in anthropics/knowledge-work-plugins, ties the APIs for each of them to `phone:write:admin`, the scope for viewing and managing all users' phone information.